To see which workspace, policy area, and flagged messages one Safety Case involves, request that case alone from Anthropic's Safety Cases API, a beta part of the Compliance API, with `GET /v1/compliance/review/cases/{case_id}`. A Safety Case carries an `id` such as `rvc_01Hq3Zt8KpWv5NcR2yLbXs7D`, its `organization_id` and `workspace_id`, a `status` such as `{"type": "open"}`, and the times `created_at` and `updated_at`. It also lists `policy_categories` (for example `["cyber"]`), an `enforcement_action` that may be `null`, and `transcripts`, whose entries pair `item_id` with `user_profile_id`. The object's `type` is `compliance_review_case`.